**Reaching a daily project faster**

Camille, a novelist, has many projects in Claude but opens the one for her current manuscript every morning. Each time, she goes to the Projects page and hunts for it among the rest.

Starring the project gives her a shortcut. A starred project appears among the starred items in the left side panel, the projects and chats list that shows when she hovers over the left side of her account.

She can star it from either of two places. On the "Projects" page, she finds the project, clicks the three dots ("..." button) in its upper right corner and selects "Star" from the menu. If the project is already open, she clicks the star icon in the upper right corner instead. Afterward, the manuscript project is available from the left side panel.